**Got a 403 with `sandbox_egress_restricted` while unblocking a connector. Is that a real error code for this call, and where should my code read it?**

It is. The Claude API's Delete Connector Request Block endpoint, `DELETE /v1/organizations/connector_request_blocks/{directory_connector_id}`, can return `sandbox_egress_restricted` with HTTP status 403. Your code finds it in the response body at `error.details.error_code`. Don't build your handling around that one code alone, because this endpoint can also return the general HTTP errors that any method can return. It also gives `404` when the connector isn't blocked or the `anthropic-beta: ce-connectors-2026-09-16` header is missing. The endpoint is part of the Connectors API, in beta for Claude Enterprise organizations only.